The write-spec skill in Anthropic's product-management plugin recommends time-boxing investigations, which means setting a fixed limit on how long a team spends looking into an unresolved item. It presents this as one of its ways to prevent scope creep and illustrates it with an example rule: "If we cannot figure out X in 2 days, we cut it".